Links for joining and starting a new Zoom meeting arrive in the JSON that the create call returns. Both embed the meeting's numeric `id`: the join link uses a `/j/` path, and the start link uses `/s/` followed by a `zak` query parameter.

```json
"join_url": "https://zoom.us/j/93123456789",
"start_url": "https://zoom.us/s/93123456789?zak=..."
```

The same JSON carries a string `uuid`, plus `host_id`, `topic`, `type`, `start_time`, `duration`, `timezone`, `created_at` and `settings`. This shape is the sample response printed in the rest-api skill of the Zoom plugin for Claude.